Sana ships her Kubernetes management tool only as a container image on Docker Hub. It is a Model Context Protocol (MCP) server, and she has no npm or PyPI package to point at when describing it for publication.

She doesn't need one. The MCP Registry (currently in preview) accepts Docker/OCI images as a package type. In `server.json`, the file that describes the server, the image goes in the `packages` array with `"registryType": "oci"`, and `identifier` holds the image reference:

```json
"packages": [
  {
    "registryType": "oci",
    "identifier": "docker.io/yourusername/kubernetes-manager-mcp:1.0.0",
    "transport": {
      "type": "stdio"
    }
  }
]
```

The value of `registryType` is `oci` even though Sana's image lives on Docker Hub. The image must be hosted on a supported container registry, and it must carry an `io.modelcontextprotocol.server.name` annotation matching the server name so that ownership can be verified.